Bash, as an Anthropic-provided tool on the Claude API, covers the need for Claude to execute shell commands. It sits on the client side, so the work is divided: Claude emits each command, and the developer's harness, meaning the application code that handles tool calls, is what runs it. Anthropic defines the tool's name, schema and usage pattern, and it supplies a reference implementation for the executing side.